**My Claude skill kicks in when I ask for the exact task it was made for. That's enough testing to upload it, isn't it?**

That covers only one item of several. Anthropic's Complete Guide to Building Skills for Claude has a "Before upload" checklist, and triggering on obvious tasks is just the first line. You should also test that the skill triggers on paraphrased requests, meaning the same need expressed in other words, and verify that it does not trigger on unrelated topics. Beyond triggering, the functional tests need to pass, and tool integration has to work if the skill uses tools. The last step on the list is packaging: the skill gets compressed as a .zip file.